**Q: Halfway through a memo in Word I realized option 2 needs real numbers. Can Claude build the spreadsheet from here, and will I be able to check its math?**

Yes on both counts. With Claude in Microsoft 365, you can make the request from Word:

```text
Build the market-sizing model behind option 2.
```

Excel opens, and the assumptions are pulled from the brief that Claude just read in Word, because the conversation carries its context from one app to the next. The result is a multi-tab model built with formulas you can inspect, so you can review how its figures are calculated before relying on them in the memo.